`safeguards-data/` is a prefix that some customer-owned Amazon S3 buckets use in Enterprise Frontier Safeguards (EFS, beta). When a bucket uses it, prefixes such as `slab/`, `slab-manifest/`, and `media/` beneath it follow the same rules as prefixes of those names elsewhere in the bucket. That covers both what deletes data, such as the lifecycle rules, and what protects object versions from permanent deletion.